**Opting into a different schema version of a beta resource**

Most `ant` CLI calls to beta Claude API resources, such as agents or sessions, need no header handling, because commands under `beta:` attach the matching `anthropic-beta` header themselves. Occasionally the default is not the desired one, as when a developer wants another schema version. That override, and nothing routine, is the purpose of `--beta <header>`:

```bash
ant beta:agents retrieve --agent-id agent_01... --beta <header>
```